**Our error handler files every `invalid_request_error` from the Claude API as a payload bug. Any case where that's wrong?**

Yes: hitting a spend limit that you set yourself also returns HTTP 400 with type `invalid_request_error`. The start of the message identifies it:

```text
You have reached your specified API usage limits
You have reached your specified workspace API usage limits
```

The first line is for the organization's self-set limit, and the second is for a workspace limit. Route both to a budget alert instead of a bug report.

The Claude Code workspace is an exception. Its limits are checked separately, so Claude Code requests over that workspace's limit can instead get a 429 carrying a `retry-after` header.